Owen's company routes model traffic from Claude Desktop on 3P through its own gateway and has no telemetry collector. He wants the gateway's logs to show which client each request was for.

Usage tags (beta), the labels that administrators define and users fill in, can do this through the `header` field, which needs Claude Desktop 19.28495.1 or later:

```json
{
  "usageTags": [
    { "name": "client", "header": "X-Client" }
  ]
}
```

Each model request of a tagged chat, task, or Code session then carries the value, for example `X-Client: Acme`, with or without a collector. The exception is a Code session that a launcher starts, which doesn't send the header.

Owen uses the header for cost reporting only. It holds what the user chose, so the gateway shouldn't grant access by it. He also avoids naming a header that carries a credential, such as `Authorization`.